**We run our own runners. Can Claude's sessions in a Slack channel run there?**

Yes. Where sessions run is controlled by the `environment_id` setting of the Claude Tag API, which is in beta for Claude Enterprise organizations only. Despite the name, it accepts two kinds of ID: an active environment, whose ID starts with `env_`, or a self-hosted runner pool, whose ID starts with `ccpool_`. The pool ID is the one for your case.

The nearest level's value applies: the channel's first, then its workspace's, then your organization's Slack defaults. You can set it on the workspace and let channels without their own value inherit it. With no level setting it, `environment_id` is `null`.